# How Messages API requests reach an Enterprise Frontier Safeguards workspace

A platform that offers Enterprise Frontier Safeguards (EFS) to its customers on Claude Platform makes two kinds of calls, and the workspace matters differently for each.

Onboarding calls are the user profile calls and eligibility list calls that onboard a customer. They are flexible about workspace: a credential for any workspace in the organization that carries your customers' traffic will do.

Messages API requests are stricter in practice. Each one goes through the workspace that its credential acts on. If that workspace is the wrong one, the request can still succeed, only without EFS. A normal response therefore tells you nothing about whether EFS applied, and the workspace has to be chosen on purpose.

How you choose depends on the credential:

| Credential | What sets the workspace |
| --- | --- |
| CLI sign-in | The active CLI profile for that workspace |
| Workload Identity Federation token | `workspace_id` in the federation token exchange, if the federation rule covers more than one workspace |
| Credential for more than one workspace | The `anthropic-workspace-id` header |
| Developer API key for one workspace | The key's scope |

For CLI sign-in, sign in under a profile for the EFS workspace, then activate that profile and confirm the result:

```bash
ant profile activate <profile>
ant auth status
```

A single-workspace Developer API key already carries its workspace in its scope, so the thing to check is that the key belongs to the EFS workspace.